When a user adds a Claude Code plugin marketplace selection, changes its source or removes it, and the update is stored on Anthropic servers, the Compliance API activity feed (`GET /v1/compliance/activities`) records it. Additions and source changes are counted together in `keys_written_count`, and removals are counted in `keys_deleted_count`. A request that clears all of the user's marketplace selections at once sets `deleted_all` to true. The record that carries these fields is the `ClaudeCodeUserMarketplacesUpdated` object, whose `type` is `claude_code_user_marketplaces_updated`.